A warehouse robotics firm runs two self-hosted Claude Managed Agents servers, both keeping agent secrets in HashiCorp Vault through the `secret_store` settings section. One runs under Docker Compose. The other sits at a site whose Vault uses a different login method altogether, and the developer is unsure how that server gets in.

For the Compose server, `approle` fits. It works with Docker Compose, on a host, or with the server Helm chart. The server logs in with a role ID plus a secret ID read from a file:

```yaml
  approle:
    role_id: <role-id>
    secret_id_file: /run/vault/secret-id
```

The second site calls for `token_file`, which covers any other Vault login method. Vault Agent runs beside the server and writes its token to the named file:

```yaml
  token_file: /run/vault/token
```

Both snippets go inside `secret_store`, and each server sets exactly one login method.